**How to inspect a Bedrock agent's memory configuration with Terraform**

The Anthropic Terraform provider (`anthropics/anthropic`, public beta) can read a Managed Agents agent on Amazon Bedrock through the `anthropic_beta_bedrock_agent` data source. The steps below check how that agent's memory tools are configured.

1. Set the required `agent_id`, the unique identifier of the agent to retrieve. The optional `version` selects an agent version and must be at least 1; leaving it out returns the most recent version.

2. Look under `tools` for the memory toolset, `tools.memory_toolset_20261030`. It exposes two read-only attributes, the Attributes List `configs` and the Attributes value `default_config`.

3. Read `default_config` first. It is the resolved default configuration for agent tools, and its two read-only attributes are `enabled`, a Boolean, and `permission_policy`, the permission policy for tool execution.

4. Go through `configs` next. The list repeats the entries that the request sent, in the request's order. Finding it empty means that the request sent no entries.

5. Sort each entry by what its tool does, using the identifier in `name`. The writing tools are `memory_write`, `memory_str_replace`, `memory_append` and `memory_delete`. The reading tools are `memory_list`, `memory_read` and `memory_search`.

Suppose a request sent an entry for `memory_append` followed by one for `memory_read`. The `configs` list would then hold two entries in that order, the first for a tool that writes and the second for a tool that reads.